**Q: I'm building a remote MCP server for people to use in Claude. What are my options for letting Claude in?**

A: Three approaches are available. With OAuth 2.0, each person signs in to your service using their own account at the moment they connect. With a static credential, Claude attaches an API key or bearer token as a request header on every call it makes; on a custom connector, whoever adds the connector types that value in once. With no authentication, your server answers anyone who knows its URL. If your tools have to act as the individual user, choose OAuth, since on Team and Enterprise plans a static key is shared by every member of the organization.